**Q: Who gets warned when our Claude for Government credit is running low? One of our organizations doesn't have an owner at the moment, and I'm worried the warning goes nowhere.**

It still reaches someone. When the balance of a Claude for Government billing account (the pool of credit your organizations draw from) runs low, alerts go out by email to an organization's owners. If the organization has no owners, the alerts are emailed to the tenant administrators instead, which covers your ownerless organization.

These emails deserve attention, because an account that runs out of balance stops usage on self-managed seat tiers in every organization linked to it. Tenant administrators can also check each account's available balance on the Billing page.